**Q: Funny thing: I typed a colon and a few letters in the Claude Code prompt and got emoji suggestions. What is this, and can I turn it off?**

That is emoji shortcode autocomplete, which Claude Code 2.1.217 added to the prompt input on July 21, 2026. A shortcode is an emoji's name between colons. Typing the complete `:heart:` inserts ❤️, while typing a partial one such as `:hea` brings up suggestions. If you would rather not have it, disable the feature with the `emojiCompletionEnabled` setting.